In Anthropic's sample prompt for a reusable QA check, part of the Education Report "How people check Claude's work," Claude delivers the check as a skill, not as text in the chat. The check is meant to catch wrong facts or numbers, reasoning or claims the author couldn't defend, context the reader needs but lacks, and a tone that won't land with the audience. The skill takes a draft as pasted text, a file, or a doc link, runs each question in order, and quotes the exact lines that decide it.